**Artifact content that cannot be served at the moment**

If the upload of an Artifact version's content hasn't finished, or was abandoned, the Claude Compliance API is unable to deliver that content when asked. Those are two examples of the condition, and the right handling is to retry with backoff. Download Code Artifact Version Content (`GET /v1/compliance/apps/code/artifacts/{artifact_id}/versions/{version_id}`) reports this situation with HTTP status `503`.